Kwame has just inherited a budgeting application in Pigment from a colleague who changed teams. He didn't build it, and before relying on it he wants an orderly check of its condition, with any problems sorted by how serious they are.

The Pigment plugin for Claude, listed in the Claude marketplace, includes auditing-a-pigment-application for this purpose. It is an execution skill, meant to be used when auditing, reviewing or health-checking a Pigment application.

Three things it covers speak to Kwame's needs. A structured audit checklist gives the review its order. Severity classification addresses his wish to tell serious problems from minor ones. The skill also covers the output format, meaning the shape in which the audit's results are presented.